A business owner stops waiting for a cash forecast that queries five systems one after another. That is the reason Anthropic's small-business plugin gives for telling Claude to fetch ledger, Shopify and Ramp data together in a single parallel batch. These additional inputs feed the same forecast model with the same logic, giving it a wider view of the business. The instruction appears in `v2_sources.md`, the "More sources" reference file of the cash-flow-snapshot skill in the anthropics/knowledge-work-plugins repository on GitHub.